A university IT administrator is building a catalog of the campus's Claude agent setups. For each entry she wants a readable label, a summary, the dates and any tags her colleagues attached.

The `anthropic_beta_deployment` data source in the Anthropic Terraform provider (`anthropics/anthropic`, public beta) returns these for a Claude Managed Agents deployment as read-only attributes. `id` is the unique identifier, `name` is the human-readable name, and `description` says what the deployment does. `created_at` and `updated_at` give the time of creation and of the last update. The tags live in `metadata`, a Map of String holding arbitrary key-value pairs, with a maximum of 16 pairs.

```hcl
output "catalog_entry" {
  value = {
    name     = data.anthropic_beta_deployment.campus.name
    updated  = data.anthropic_beta_deployment.campus.updated_at
    metadata = data.anthropic_beta_deployment.campus.metadata
  }
}
```